**Deciding whether to keep Auto mode on in a third-party Claude Desktop deployment**

Claude Desktop v6.28899.2 (2026-11-19) widened what Auto mode's safety check decides in third-party (3P) deployments. Setting `autoModeEnabled` to `false` ends Auto mode on every model, so weigh these cases together.

*People work on Opus 4.6 or Sonnet 4.6.* With Bedrock, Vertex AI, Foundry or a Claude apps gateway, the release added Auto mode as a choice for these two models. It isn't their default. People could pick it in Code, and in Cowork where `autoModeEnabled` is `true`.

*Shell commands in Plan mode must prompt a person.* On those same models and providers, Plan mode, which Claude can enter by itself, let Auto mode's safety check decide on shell commands instead of asking. Keeping the prompts took `autoModeEnabled` set to `false`.

*Approval cards matter in Cowork.* On macOS and Linux with `autoModeEnabled` at `true`, the safety check replaced the approval card for saving a skill, requesting a folder or changing a scheduled task. Windows kept the card, and a folder outside `allowedWorkspaceFolders` was still refused.

*A Claude apps gateway serves the settings.* Sessions there used the provider's check. Avoiding it meant setting `autoModeEnabled` to `false` in each policy. Putting `inferenceGatewayAutoModeServerChecks` in `gateway.yaml` isn't an alternative, because the gateway then won't start.

*Auto mode should stay on but follow local policy.* The release added `autoModeRules`, which tells Auto mode in Cowork and Code what the organization trusts and what to block or allow. Start each list with `$defaults` to keep the built-in rules. A model applies the rules, so a block isn't guaranteed, and a malformed value turns Auto mode off until it is fixed.